Why does the Claude API support one more model for task budgets than Microsoft Foundry (hosted on Anthropic) or either Claude Models on Google Cloud offering? Task budgets, a beta on the Messages API, set an advisory token total for an agentic loop. Those three cloud options share a 14-model list, and all 14 also appear on the Claude API. The extra entry, absent from every cloud platform including Claude Platform on AWS and Foundry hosted on Azure, is Claude Mythos Preview.